Players of an online game chat with a Claude agent, and the studio's backend forwards their messages. Two new functions are planned: one shows a player's inventory, and one permanently deletes a character. The developer asks which should pause for a moderator.

In Claude Managed Agents both are custom tools, run by the studio's application, and each takes a `permission_policy`. The recommendation for a new tool is `auto`, provided the client checks `evaluated_permission` on the `agent.custom_tool_use` event before it runs anything. That suits the inventory lookup.

`always_ask` is the choice in three cases: a person must approve, the tool's effects can't be undone, or relayed end-user text alone should not make it run. Character deletion is irreversible and is prompted by forwarded chat, so it gets `always_ask`. The studio's existing tools keep their current policies unless someone asks for a change.